The PDF Viewer plugin (`pdf-viewer`), published in Anthropic's knowledge-work-plugins repository on GitHub, is a plugin for viewing, annotating and signing PDFs in an interactive viewer. It does not rely on a remote connector. Instead it uses a local MCP server, meaning that the PDF server process runs on the user's own machine, where it is launched with `npx`.